A company that already has a first-party Claude API organization, or a Claude Enterprise organization bought through AWS Marketplace, still receives a fresh Anthropic organization when it signs up in the AWS Console for Claude Platform on AWS. The new one is linked to the AWS account and stands apart from the earlier ones. Because an existing organization can't be converted in place, a move from a first-party Claude API organization should be planned as a cutover to the new one.